During code review of a library catalog chatbot on Claude Sonnet 5.6, a reviewer spots a gap. After a patron picks a book, the Python code appends a message that points to `place_hold` by name, yet `place_hold` appears nowhere in the request's tool list.

This is a pitfall of mid-conversation tool changes (beta; header `mid-conversation-tool-changes-2026-07-01` or `inline-tools-2026-09-15`; not on Claude Sonnet 5). A `tool_addition` that uses `tool_reference` cannot introduce a brand-new tool. The named tool must be declared in `tools[]` up front, with `"defer_loading": True` when it should start hidden:

```python
{"name": "place_hold", "description": "Place a hold on a book",
 "input_schema": {"type": "object", "properties": {"isbn": {"type": "string"}}},
 "defer_loading": True}
```

The existing message can then surface it:

```python
{"role": "system", "content": [
    {"type": "tool_addition", "tool": {"type": "tool_reference", "name": "place_hold"}},
]}
```